Yusuke Kaji, General Manager of AI for Business at Rakuten, and his team saw the constraint on building agents shift: it used to be who could write code, and it became who understands the business problem. In a July 2026 Anthropic article, Kaji said the modern corporation is designed to minimize the cost of communication. He believed agents like Claude Code can also minimize the cost of new innovation, letting hidden talent scale their potential "100 times more."